What `/claude-api build-eval` delivers is a runnable eval, meaning a test of a Claude-powered app that can be executed to produce grades. This command of the `claude-api` skill aims for two properties in its result. The user has to trust the eval, and the eval has to be solid enough that deploy decisions could be made from it. A written explanation of evals does not satisfy the command's goal, so the workflow conducts its interview with the user and works through the sign-offs instead of summarizing the process.